A frontend developer named Tomas draws a bar chart of where his agent's context tokens go. He picks rows by comparing their display labels, and he wants something sturdier.

In the TypeScript Agent SDK, each row of `categories` in the `getContextUsage()` response can carry an `id`, an identifier such as `mcp_instructions`, `memory_files` or `free_space`. The field requires Agent SDK v0.3.304 or later. Tomas should match on `id` when he needs one particular row. When he wants to group rows, he should match on `kind` (`"used"`, `"free"`, `"buffer"` or `"deferred"`, Agent SDK v0.3.268 or later) and not on the display `name`.

```typescript
const usage = await q.getContextUsage(); // q is the Query from query()
const memory = usage.categories.find((c) => c.id === "memory_files");
const used = usage.categories.filter((c) => c.kind === "used");
```

A later Claude Code version can send an `id` that his installed types don't list, so his code should treat an unrecognized `id` as absent.